`AnthropicAwsClient` in C# fixes how it authenticates when it is built. To use another key, construct a new client with `ApiKey` in `AwsClientOptions`. The build-time rule also covers the Bedrock, Bedrock Mantle, Foundry and Google Cloud clients and `AnthropicVertexClient`, most of which use the `Authorization` header. In package releases that depend on Anthropic C# SDK v13 (Claude API version `2026-10-21`), an `ApiKey` or `AuthToken` set through `WithOptions` on any of these clients is ignored.